**400 error after upgrading to a newer Claude model**

*Swapped `claude-opus-4-6` for `claude-opus-5-6`. Now every call with a thinking budget returns 400. Why?*

Claude 4.7 and later models don't accept a manual thinking budget. The Claude API returns a 400 error for `budget_tokens`, which the Java and PHP SDKs spell `budgetTokens` and the C# and Go SDKs spell `BudgetTokens`. That field belongs to extended thinking, the mode where you set the budget yourself. Move the request to adaptive thinking, where Claude determines how much reasoning is needed. In Python the change is:

```python
# Before
thinking={"type": "enabled", "budget_tokens": 10000}

# After
thinking={"type": "adaptive"}
```

To control thinking depth from then on, set `output_config.effort`, for example `output_config={"effort": "high"}`.